**I set `HTTPS_PROXY`, so why can't the server reach GitHub for clones?** Our egress rules block everything except the proxy, and we run self-hosted Claude Managed Agents.

That egress rule would explain it. Git traffic in self-hosted Claude Managed Agents doesn't use `HTTPS_PROXY`, even though repositories are attached by HTTPS URL. The server, which relays Git traffic for sessions, opens its connection straight to the Git host. Your network therefore has to allow a direct connection from the server to that host, `github.com` in your case. Network access is separate from the server's own allow list, so the host must also appear in `git.allowed_hostnames` in the settings file before sessions can use it.